**Q: When a vendor's liability cap is too low, what number does the contract-review SaaS example suggest countering with?**

The worked SaaS example for the contract-review skill in Anthropic's Small Business plugin responds to a three-month cap by recommending a cap at 12 months of fees paid (USD 2,400 in its fictional contract) or a fixed floor of USD 50,000 for data security incidents. Its suggested wording combines the two by taking whichever is larger:

> "Vendor's total liability shall not exceed the greater of (a) fees paid in the twelve (12) months preceding the claim or (b) USD 50,000 for claims arising from data security incidents."

The example review also says it is not legal advice and that binding decisions call for an attorney.